**Q: Claude Code on Vertex AI webinar: anything beyond setup?**

Several things. Besides showing how to set Claude Code up on Google Cloud's Vertex AI, the on-demand webinar "Ship Code Faster with Claude Code on Vertex AI" on Anthropic's claude.com site explains Claude Code's core capabilities and how they map to real development workflows. It also covers best practices for building with Claude Code on Google Cloud, with the goal that viewers can apply them. In addition, the session answers some of the top questions that the developer community asks about building with Claude on Vertex AI.